"I don't mind keeping a program running. I mind writing the plumbing inside it." That is how a developer at a brewery-supply wholesaler describes his stock-reordering helper, which has to consult Claude and run lookups over several steps.

The Claude Agent SDK matches that preference. It provides the agent loop, the repeated cycle that drives an agent through a task, and it provides tool execution, the running of the agent's tools. Both come ready-made, and both run in a process that the developer operates. This puts the SDK in the middle of the three Claude build paths. With the Messages API he would write the loop and run tools and infrastructure himself. With Claude Managed Agents, Anthropic would host the loop, tool execution and runtime. The SDK supplies the plumbing while the process stays in his hands.